**Local tasks** and **Allow local MCP servers** are settings an Owner checks before setting up Claude Science (beta) in Cowork for a Team or Enterprise organization that keeps **Chat and Cowork unified** off. The Owner confirms that Cowork is on, and if these two settings appear, they need to be on as well. **Local tasks** is in **Organization settings > Capabilities**, and **Allow local MCP servers** is in **Organization settings > Connectors**. The second setting also lets members run local servers they add themselves, and a device policy can override it.